Ten minutes pass between granting access to a Google Cloud Storage bucket and that access working. Since Anthropic checks a bucket at the moment the storage is activated, and Terraform activates storage as part of creating it, the wait has to be allowed for before the apply. The 10-minute figure is documented for the `anthropic_beta_external_storage` resource in the Anthropic Terraform provider.